Tool use is the capability that lets developers equip Claude with their own custom tools. These are external, client-side tools and functions that Claude can interact with to carry out tasks. In its March 13, 2025 announcement of API updates for Claude 3.7 Sonnet, Anthropic gave two examples of such tasks: extracting structured data from unstructured text, and automating simple tasks via APIs.